A freelance developer named Hana has taken a contract to add generated video and a live on-screen character to a museum's kiosk software. She has never written code against Runway's API, and she wants her coding agent to have direction on how the pieces are integrated.

The Runway Dev plugin in the Claude marketplace includes skills for this. The skills provide guidance on using Runway's official SDKs and on integrating five things: models, Model Routers, Recipes, Workflows and live avatars. Hana's video feature falls under integrating models, and her on-screen character falls under live avatars.

Skills are the guidance side of the plugin. The other side is the Runway Dev MCP, which connects to a Runway Dev account so that the agent can inspect and manage project resources. Hana still writes the kiosk application so that it calls the Runway API, because that is where media generation runs.